Four extra jobs, among others, await certain Messages API projects after the standard Claude Haiku 5.5 checklist. Prompts need reviewing. Handling is needed for two stop reasons, `model_context_window_exceeded` and `refusal`. A text editor tool, if used, should be `text_editor_20250728`. Code execution on `code_execution_20250522` should advance to at least `code_execution_20250825`. These additions, stacked on all the Claude Haiku 4.5 changes, apply to code that currently calls Claude Haiku 3 or Claude Haiku 3.5.